Deciding what a key should be allowed to do in Claude Enterprise (claude.ai) user management comes down to the resource and whether you read or write. Viewing members or invites takes `read:members`, and changing them takes `write:members`. Viewing groups takes `read:rbac_groups`, and changing them takes `write:rbac_groups`. If a tool only reads, `read:org_audit` alone reaches all of these `GET` endpoints. In every case the credential is an Enterprise Admin API key.